**Simulator actions governed by the permission mode**

The session's permission mode in Claude Code Desktop still governs three actions after you allow a device in the iOS Simulator pane (public beta on macOS), unless strict sandbox mode blocks them:

* Opening a URL on the device, such as a deep link or a page in Safari, because a URL can carry data off the device
* Building the app, because `xcodebuild` runs your project's build scripts on your Mac
* Installing and launching the app, because Claude can run any app it names, not only the one you're building

Checking on a build already in progress doesn't prompt.